`score_genes_cell_cycle` is the scanpy tool named for cell cycle scoring in the scverse quality control guidelines of the single-cell-rna-qc skill, part of Anthropic's bio-research plugin. Cell cycle scoring allows an analyst to regress out, or otherwise account for, cell cycle phase in single-cell RNA-seq data. The guidelines recommend it when cell cycle effects confound the biological signal. It is an advanced consideration that the skill's workflow does not include.